A command-line tool that drafts commit messages has three sign-in callbacks: one on `localhost`, one on `login.example.com`, and one on a separate domain that the company also owns. Its homepage is `https://www.example.com`. The maintainers want to publish it as a Linked billing app, the beta Claude Platform OAuth feature that bills requests to customers' linked organizations.

When publishing, each redirect URI has to be on the homepage's hostname with any leading `www.` dropped, or on a subdomain of it. Here that hostname is `example.com`, so `login.example.com` passes. The `localhost` URI is exempt, as are local URIs on `127.0.0.1` and `[::1]`.

The third callback is the problem. It is allowed only if domains that the organization already proved cover the homepage and every non-local redirect URI. Otherwise the maintainers move that callback under `example.com` or remove it before submitting.